**Setup checks for the context engineering notebook**

```python
import os
from pathlib import Path
import anthropic
from dotenv import load_dotenv

load_dotenv()
if not os.environ.get("ANTHROPIC_API_KEY"):
    raise ValueError("ANTHROPIC_API_KEY not set. Add it to a .env file or export it.")

CORPUS_PATH = Path("research_corpus.py")
assert CORPUS_PATH.exists(), (
    f"research_corpus.py not found in {Path.cwd()}. It should be alongside this notebook."
)

client = anthropic.Anthropic()
MODEL = "claude-sonnet-4-6"
```

These Python checks fail if `ANTHROPIC_API_KEY` is missing from both the environment and `.env`, or if `research_corpus.py` is not found in the working directory. Users of the cookbooks repo therefore start in `tool_use/context_engineering`. Python 3.11 or later is needed, with `anthropic`, `python-dotenv` and `matplotlib` installed, and the published run printed SDK version 0.84.0. The code comes from the Claude Cookbook "Context engineering: memory, compaction, and tool clearing", dated March 20, 2026.